**Q: Is it true Claude can do the analysis in a spreadsheet and then carry it over into slides?**

Yes, as an early research preview. On February 24, 2026, Anthropic released the ability for Claude to handle multi-step tasks end-to-end across Excel and PowerPoint, passing context from one Office add-in to the other. Anthropic's example of a larger project this allows is running an analysis in Excel and turning it into a presentation in PowerPoint. The preview was made available for all paid plans on Mac and Windows. Getting started meant downloading two add-ins, Claude in Excel and Claude in PowerPoint.